**Stopping an action when the hook breaks**

A hook meant to guard actions in Claude Desktop SSH sessions can itself fail. An administrator who wants the action blocked in that case adds one more field to the command hook in the remote machine's Claude Code managed settings. It sits next to `"command"` and reads `"onFailure": "block"`, as in `{"type": "command", "command": "/opt/claude-hooks/scripts/guard.sh", "onFailure": "block"}`. With the field in place, run a test to confirm that it works.